A federation issuer, a service account, and a federation rule make up the Anthropic half of Workload Identity Federation (WIF) for AWS. The issuer registers the source of tokens, and the rule matches tokens and targets the service account. Whoever performs the setup needs permission to create all three in the Claude Console for the Anthropic organization. The values are identical whether they are typed into the Console wizard or sent to the Admin API.